Nadia had uncommitted edits in her main checkout and wanted Claude Code to try a risky rewrite without touching them. Her habit was to clone the repository into a second folder first.

Git worktree isolation removes that step. A worktree is a separate working directory for the same repository. Claude Code 2.1.49 (February 19, 2026) added the `--worktree` flag, short form `-w`, which starts Claude in an isolated git worktree:

```bash
claude --worktree
```

That release also let subagents use `isolation: "worktree"` to work in a temporary git worktree. A day later, version 2.1.50 (February 20, 2026) added declarative support in agent definitions:

```yaml
isolation: worktree
```

Nadia used `-w` for the one-off rewrite and added `isolation: worktree` to the definition of her refactoring agent so that it ran in an isolated worktree.